**Fewer models on Managed Agents than on the Messages API?**

*Moving from raw Messages calls to Managed Agents. Will I lose model choices for adding system instructions mid-conversation?*

Not on the Claude API or on Claude Models on Google Cloud (Anthropic managed). Both platforms offer mid-conversation system messages through the Messages API and through Managed Agents, and the same 13 models apply in each case:

- Claude Fable 5, 5.1 and 5.2
- Claude Mythos 5, 5.1 and 5.2
- Claude Opus 4.8, 5, 5.5 and 5.6
- Claude Sonnet 5.5 and 5.6
- Claude Haiku 5.5

The mechanism is what changes: you send a `system.message` event in Managed Agents instead of appending a `role: "system"` message to `messages`. Other platforms, such as Amazon Bedrock, have their own model lists.